Hold off on revoking when setup refuses the certificate authority (CA) that your Claude Enterprise MCP tunnel is currently using. Requests fail immediately on any install that still uses a revoked CA. If the refusal came because the CA can't issue a server certificate lasting its full 90 days, leave the CA in place and replace your own CA through that procedure. Setup reports the refusal as `the CA that you supply is not usable`.